# Worked example: a provider team evaluates four Claude for Healthcare skills

Suppose a provider's informatics team wants to try Anthropic's Claude for Healthcare plugin. Because the plugin is experimental and is provided for evaluation against test or sandbox systems, the team works with a sandbox electronic health record (EHR) system. It has four tasks and matches a skill to each.

**Task 1: get the record.** The team uses `fhir`, a skill for providers. It connects to the EHR's FHIR R4 endpoint using SMART on FHIR and pulls a test patient's chart and notes.

**Task 2: turn note text into structured data.** Here the team picks `clinical-note-extract`, which serves providers and researchers. The skill extracts structured data from clinical notes with span-level provenance, which ties the extracted data to particular spans of the note.

**Task 3: code the diagnoses.** The `icd10-cm` skill, intended for payers and providers, takes a clinical note and produces claim-ready ICD-10-CM diagnosis codes. It does this via the ICD-10 connector.

**Task 4: review an authorization request.** For a sample prior authorization request, the team turns to `prior-auth`. This skill, also shared by payers and providers, reviews such requests with clinical documentation synthesis.

Tasks 2 and 3 both begin with a clinical note, and the desired output decides between them: `clinical-note-extract` yields structured data with provenance, while `icd10-cm` yields diagnosis codes for a claim. The team treats all four outputs as evaluation results, since the plugin is not validated for clinical use and should not drive patient-care or coverage decisions without qualified human review.